The head of a market research team wonders how often her analysts have Claude look things up online. Her developer searched the chat and Cowork blocks of the usage data and found no matching field. The number sits one level higher in the List User Activity response, an endpoint for Claude Enterprise organizations that requires an API key with the `read:analytics` scope.

```
GET /v1/organizations/analytics/users?date=2026-10-13
```

Each entry in the returned `data` array has a top-level `web_search_count`, the number of web searches performed. It sits alongside `user` and `cowork_metrics`, not inside a product object, so the developer reads it directly from the row. Data is typically available with a 1-day lag and may be revised by a few percent over the following days.